# Filesystem settings in the Python Agent SDK

A program built on the Python Agent SDK (the `claude-agent-sdk` package) can read Claude Code settings files from disk. Which files it reads is governed by one small type:

```python
SettingSource = Literal["user", "project", "local"]
```

Values of this type go in a list, and that list is the `setting_sources` option of `ClaudeAgentOptions`, the configuration object that `query()` accepts. Each value names one file:

| Value | What it holds | File |
| :- | :- | :- |
| `"user"` | Global user settings | `~/.claude/settings.json` |
| `"project"` | Shared project settings, kept in version control | `.claude/settings.json` |
| `"local"` | Local project settings | `.claude/settings.local.json` |

The local file is gitignored when Claude Code saves a setting to it, whereas the project file is the one a team commits and shares.

Leaving `setting_sources` unset does not mean that nothing loads. In that case `query()` picks up all three sources, matching what the Claude Code CLI does. One exception applies: setting the `skills` option changes the default for `setting_sources`, so the all-three behavior should not be assumed there.

With several files in play, two of them can disagree about a setting. For most settings the order from strongest to weakest is:

1. Local settings (`.claude/settings.local.json`)
2. Project settings (`.claude/settings.json`)
3. User settings (`~/.claude/settings.json`)

As an illustration, suppose a developer's home file and the repository's shared file both set a value that follows this order. The shared project file wins. If the developer also sets that value in `.claude/settings.local.json`, the local file wins over both. The order covers most settings rather than all of them.